**Is the issuer entry's `name` just a label? I wanted to rename it from "legacy" to something nicer while switching our provider to HTTPS on self-hosted Claude Managed Agents.**

No, it carries real weight. The server records a resource's owner as the pair of the issuer entry's `name` and the caller's subject, where the subject is whichever ID `subject_claim` selects. Alter either half and ownership no longer lines up: callers can be locked out of their own resources or take over resources that belong to someone else.

So when an upgrade from 0.17.0 or earlier makes you move the issuer to HTTPS, hold three things fixed: the provider, the entry `name`, and the subjects. Verify that subjects match at the HTTPS address before changing anything.